**Choosing a source type by where the plugin lives**

Where a Claude Code plugin is stored decides how its marketplace entry should point to it. A marketplace is the catalog Claude Code installs plugins from. Plugins kept in a git repository belong under one of three source types: `github`, `url`, or `git-subdir`. Plugins published as a registry package, or packed as a tarball file reachable by link, fit the `npm` source. Its `package` value must then be the bare package `name`, a `name@version`, or the tarball link.